**Q: I run Claude Code with an API key and telemetry switched off. Why can't it send files to my connected apps?**

Both settings block it. File transfers with connectors, which are in beta, require you to sign in to Claude Code with your Claude account. They don't work with an API key or through a cloud provider.

Next, check that none of these is set, because each one turns off file transfers in Claude Code:

```
DISABLE_TELEMETRY
DO_NOT_TRACK
CLAUDE_CODE_DISABLE_NONESSENTIAL_TRAFFIC
```

Any one of the three is enough to stop Claude Code from sending files to connected apps or saving files from them.